**Q: I've managed to hit both extremes with scVI. In one run my batches refused to mix, and in another everything blended so much that real differences vanished. What causes each?**

The scVI/scANVI troubleshooting table in the scvi-tools skill of Anthropic's bio-research plugin lists both problems. It attributes batches not mixing to too few shared genes, and the fix is to use more highly variable genes (HVGs) and check the gene overlap. Your second case is over-correction, which the table attributes to biological variation being removed. There the fix is to use scANVI with labels. scANVI is the semi-supervised extension of scVI that uses cell type labels for better biological preservation, and partial labels are acceptable.